A sheet-music marketplace's exporter treats every rejected request as a programming mistake and opens a bug ticket. Some tickets turn out to be valid requests for extremely long desktop conversations, and the team wants those routed elsewhere.

Claude's Compliance API labels this case with a code. When a page of a local session (one run on a user's machine) is too large to read, the 400 body carries `transcript_page_read_limit_exceeded` in `error.details.error_code`. In Python, with the JSON body parsed into `body`:

```python
code = body["error"].get("details", {}).get("error_code")
oversized = code == "transcript_page_read_limit_exceeded"
```

The type cannot separate it, because other 400s are also `invalid_request_error`. The message text is unsafe to match, since it might be reworded. The check belongs only on calls to `GET /v1/compliance/apps/sessions/local/{session_id}/messages`, as no other endpoint returns this error.